A user who has seen the report from a brand discovery run can proceed to guidelines immediately or clear up ambiguities beforehand. Proceeding immediately means chaining to `/brand-voice:generate-guidelines`, which takes the discovery report as input. Clearing things up means going through the high-priority questions ahead of generation. The Brand Voice plugin's `discover-brand` skill names these options "Generate guidelines now" and "Resolve open questions first", respectively.